**Why developers see a security approval dialog after gateway telemetry is enabled**

A security approval dialog appears in each interactive Claude Code client when Claude apps gateway pushes OpenTelemetry exporter settings to it. The default state for client telemetry through the gateway is off, and it stays that way until an administrator lists somewhere to forward it. Adding that destination turns telemetry on for the developers who are connected, and the gateway setting that does so is `telemetry.forward_to`.